# Reading the Weekly Prep Brief Template

The `weekly-prep-brief` skill in the Common Room plugin ends with one document, sorted by meeting date and time. It opens with a week overview, which flags accounts with urgent signals (at risk, trial expiring, expansion opportunity), points out meetings that need special preparation or executive involvement, and gives the external call count with estimated time.

Each meeting then follows this template:

```
### [Company Name] — [Time]
**Attendees:** [Names and titles]
**Meeting type:** [Discovery / QBR / Renewal / Expansion / etc. — say if inferred]

**Company Snapshot**
[4–5 bullets: account status, top signals, recent activity]

**Attendee Profiles**
- **[Name]** ([Title]): [2–3 bullets on their signals, persona, conversation angle]
- [Repeat per attendee]

**Top Signals This Week**
[2–3 most relevant signals for this specific call]

**This Week's News** [If notable news found]
[Only genuinely noteworthy findings — funding, leadership changes, major press]

**Recommended Objectives**
[1–2 sentences: what to accomplish in this meeting]
```

The news block is conditional. The skill's recency check, which is secondary to Common Room data, consists of a `"[company name]" news` search over the last 7 days, plus a name search for recent posts or interviews when an attendee is an executive. Only noteworthy findings such as funding, leadership changes or major press are kept.

Sometimes Common Room returns little about a meeting's account or attendees. Claude is then told to label the meeting "Limited Data", present just what came back along with any web findings, and state what is missing so that the rep can check before the call. The instruction reads: "Don't fill the template; every fact must come from a tool call."